PwC's internal Claude training was first planned around the Claude chat version. The firm decided instead to run it in the Claude Code CLI (command-line interface) within VS Code. Partner Ussama Baggili told Anthropic that the decision came from believing in choice and from not assuming that the planners knew best how the Claude products would be used. The aim was to start building muscle memory on more technical usage, after which trainees could decide which product they preferred for regular use.